Not every per-item value reaches an `--on-work` script automatically in self-hosted Claude Managed Agents (beta). The identifiers do: the `ant` CLI poller passes the claimed work item's ID as `ANTHROPIC_WORK_ID` and the ID of the session it represents as `ANTHROPIC_SESSION_ID`. The secret that each work item holds for its session does not, because the poller never sets it. You have to forward that secret on your own, in the variable `ANTHROPIC_WORK_SECRET`.